**`CMA_PG_USER` and `CMA_PG_PASSWORD`**

`CMA_PG_USER` and `CMA_PG_PASSWORD` are the two PostgreSQL settings in the `.env` file of the self-hosted Claude Managed Agents Compose stack. The first names the database's role and is set to the fixed value `cma_server`. Leaving it out keeps the stack from starting. The second is the database password, which `openssl` generates when the file is written.

```bash
CMA_PG_USER=cma_server
CMA_PG_PASSWORD=$(openssl rand -hex 32)
```